A community radio station keeps its playlist server at `100.64.12.7`, and the scheduling agent can't reach it. A volunteer suggests permitting every address so the show can go on.

The station uses MCP tunnels on Claude Platform (research preview), whose proxy dials only RFC1918 private addresses by default. For a legitimate upstream MCP server outside those ranges, the fix is to add the narrowest CIDR that covers its address to `upstream.allowed_ips`:

```yaml
upstream:
  allowed_ips:
    - 10.0.0.0/8
    - 100.64.12.7/32
```

The `10.0.0.0/8` line keeps the station's other tool servers reachable, because setting `allowed_ips` replaces the RFC1918 default. The volunteer's idea amounts to `0.0.0.0/0`, which disables server-side request forgery (SSRF) protection entirely. Avoid that value outside of local testing.